**The `claude remote-control` subcommand**

`claude remote-control` is a Claude Code subcommand that was added for external builds in version 2.1.51. According to the changelog, it enables local environment serving for all users.

```bash
claude remote-control
```

A later release, Claude Code 2.1.58, had a single listed change, which was expanding Remote Control to more users.